**Q: We load-tested a Claude API app that uses the web search tool and expected a wave of HTTP errors once searches got throttled. Every call came back successful. Did we never hit the limit?**

You may well have hit it. When the web search tool itself fails, rate limiting included, the Claude API still returns HTTP 200 and reports the failure in the response body. Look inside the `web_search_tool_result` block:

```json
{
  "type": "web_search_tool_result",
  "tool_use_id": "srvtoolu_a93jad",
  "content": {
    "type": "web_search_tool_result_error",
    "error_code": "too_many_requests"
  }
}
```

Count those blocks in your load-test logs instead of counting status codes. One situation that does produce an HTTP error is different in kind: if an administrator has disabled web search for your organization, a Messages API request that includes the tool fails with a 400 `invalid_request_error`.